**Q: I'm new to the Agent SDK and doing Anthropic's agent-sdk-workshop. Before I touch any code, could someone lay out the whole process for getting a tool of my own into a breakout?**

A: It takes four steps, all in Python:

1. Open the shared library, `02-breakouts/_shared/tool_library.py`.
2. Find the category (group of tools) that fits, or start a new block, and write an async function decorated with `@tool`.
3. Register the function in two places: the `tools` list of the category's `create_sdk_mcp_server()` call, and the category's list of names in the `TOOL_CATALOG` dict.
4. Add the category to `TOOL_CATEGORIES` in the breakout's `config.py`, then re-run.

For the last step, a breakout that uses the `knowledge` tools plus a new `notifications` category has this line:

```python
TOOL_CATEGORIES = ["knowledge", "notifications"]
```